The Hosted on Anthropic option of Claude in Microsoft Foundry is recommended in two situations: the workload needs a model that is hosted only on Anthropic, or it needs a feature that is available only when hosted on Anthropic. This option comes with a limit, because its deployments can only be of the Global Standard type. Outside those two situations, the other option, Hosted on Azure, is the recommendation for most workloads.